"Why do you want me to trust this web address?" asks the Linear admin at a software startup, after the Claude owner sends her a URL to add to the workspace so that staff get Linear without signing in separately.

The URL belongs to Claude-issued auth, a beta identity source within Enterprise-managed auth, Claude's central connector authorization for Team and Enterprise plans. When a member uses the connector, Claude sends it a signed assertion indicating which user signed into Claude. Claude sends it under an issuer URL that is unique to the organization.

The connected service uses that issuer URL to confirm that Claude signed the sign-in for a current member of the organization. That check works only if the service lists the URL as a trusted issuer, which is why the Linear admin has to add it in Linear's admin console for the company's workspace.